**How to listen for agent and error events in the Zoom Cobrowse SDK**

These steps follow `references/api-official.md`, the API reference inside the `cobrowse-sdk` skill of the partner-built Zoom plugin in Anthropic's knowledge-work-plugins GitHub repository. That file documents how the Zoom Cobrowse SDK is initialized and configured, along with its methods and events. In the code below, `cobrowse` is the SDK instance.

**Learn the subscription pattern.** Every event is attached in the same way, with `cobrowse.on('<eventName>', callback)`. Five names are available: `sessionStarted`, `agentJoined`, `agentLeft`, `sessionEnded` and `error`. This guide uses three of them.

**Detect an arriving agent.** Subscribe to `agentJoined`. The agent object identifies the agent by display name and by user ID.

```javascript
cobrowse.on('agentJoined', (agent) => {
  // agent.name - Agent display name
  // agent.userId - Agent user ID
});
```

**Detect a departing agent.** Subscribe to `agentLeft`, which signals that the agent has disconnected. The callback receives an agent object, although the reference lists no fields for it under this event.

```javascript
cobrowse.on('agentLeft', (agent) => {
  // Agent disconnected
});
```

**Catch failures.** Subscribe to `error`. Two fields are documented on the error object: `error.code` is the error code, and `error.message` is the description of the error.

```javascript
cobrowse.on('error', (error) => {
  // error.code - Error code
  // error.message - Error description
});
```

The two remaining events concern the session as a whole. For further detail, the reference points to Zoom's SDK Reference at https://developers.zoom.us/docs/cobrowse-sdk/sdk-reference/.